`pairing` is the default access policy of the Claude Code Discord plugin, and its purpose is capturing IDs. Once paired, the user should switch to the `allowlist` policy so that strangers don't get pairing-code replies from the bot. The change can be made by asking Claude to do it or by running the command directly:

```
/discord:access policy allowlist
```